Step 2 of the `deposition-prep` workflow in Anthropic's claude-for-legal litigation-legal plugin pulls the witness's documents from the eDiscovery platform, which is Everlaw, Relativity or DISCO if connected. It gathers documents the witness authored, documents sent to or from the witness, documents mentioning the witness by name, and calendar entries and meeting notes with the witness present. Claude is told to organize them by date and flag the "hot docs," the ones that matter most for the case theory.